**PowerPoint, Google Slides, or unknown**

A presentation session in the Compliance API local session list (Claude Enterprise) is labeled `office_agents/powerpoint` for Claude for Microsoft 365 or `office_agents/google_slides` for the Google add-in. The Microsoft side also has `/excel`, `/word`, and `/outlook`; the Google side has `/google_docs` and `/google_sheets`. When the app went unrecorded, the session could belong to either vendor's add-ins, no other response field settles it, and filing it under Microsoft 365 would be a guess. In that case `product_surface` reads simply `office_agents`.